A student on a Pro plan, Aiko, used to code all afternoon in one Claude Code session. After she started handing Claude a whole list of tasks to run side by side, she hit her limit much earlier.

She had moved to Projects (public beta), which reaches usage limits sooner than a single session, especially on Pro. Three things draw on the plan. Running threads are each a full session, and several can run at once. The project conversation spends its own tokens as Claude reads what threads report and decides what to do next. Threads watching a pull request use the plan again when they wake. Aiko can see token use by thread under **Usage** in **Project settings**.